Seven days after a click and 1 day after a view are the attribution windows ad platforms often use, and they are one cause of platform conversion counts running above CRM counts. Other causes are cross-device attribution that is invisible to the CRM, several platforms claiming one conversion from a customer who touched multiple ads, and view-through conversions, where a person saw an ad without clicking and purchased later. This explanation comes from the ad-manager skill in Anthropic's Small Business plugin.